**Q: The Zoom REST API gave me a `join_url`. I can hand that to the Meeting SDK to join the meeting inside my app, right?**

No. The REST API preflight runbook in the partner-built Zoom plugin, in Anthropic's knowledge-work-plugins repository, lists this among its common integration mixups. The REST `join_url` is a browser link, and it is not a Meeting SDK join payload.

The confusion comes from treating Zoom's developer products as one thing. According to the runbook, the REST API creates and manages Zoom resources, while the Meeting SDK and the Video SDK are separate integration surfaces. A value that the REST API returns as a browser link therefore shouldn't be used as the Meeting SDK's join payload.